Up to 90 percent lower cost and up to 80 percent lower latency: those were the ceilings Anthropic cited on December 17, 2024, for reusing cached prompt content in the Claude API. Actual savings depend on the model, since cache reads are priced differently from one model to another. An application that sends the same long instructions with many requests has content suited to this reuse. The feature is prompt caching, and that December date was when it stopped needing a beta header.